Marisa, a security reviewer at a logistics company, has to approve a packaged set of skills before colleagues use it in claude.ai. She wants a quick signal of how much the package can touch outside the chat, without opening every file.

The Plugins API, available to Claude Enterprise organizations only, provides that signal. When the package is uploaded with the Create Plugin endpoint (`POST /v1/organizations/plugins`), the returned `BetaPlugin` object has a `reach` field saying how far the served version reaches. The value is `"contained"`, `"privileged"` or `"remote"`, or `null` if the version is not classified. `remote` means it declares an MCP server or a CLI, or something that counts as one. `privileged` covers versions that are not `remote` but declare things such as hooks, settings or pre-approved tools. Otherwise it is `contained`. Marisa treats `null` as unclassified and reads those files herself.